Apple's on-device model is the fit for lightweight work in a Foundation Models app: it is fast, private and usable offline. Claude, offered through the beta Claude for Foundation Models Swift package, takes over when a task needs larger context, frontier reasoning, or server-side tools such as web search and code execution. Both run behind `LanguageModelSession`, so changing between them is a matter of passing a different `model:`.

```swift
let model = ClaudeLanguageModel(name: .sonnet5, auth: auth)
let session = LanguageModelSession(model: model)
```